**Security work done by staff, delivered to customers as finished results**

When a firm's own employees operate Claude for a client's security work, review the results, and hand over only the finished deliverables, the client has no way to prompt the model and never views raw output. Anthropic's Cyber Verification Program (CVP) classifies this arrangement as a managed service. Applications are open once the firm holds a CVP tier. The firm prepares a description of the service's operation, of who runs the model, and of what the customer gets. It also names a security contact and gives the signing company officer's name and title.